Knitters ask a pattern app for a full sweater pattern, then watch an empty panel. The developer has covered the wait with a fake progress bar, because Claude passes the whole pattern as one large argument to a tool.

Fine-grained tool streaming on the Claude API targets exactly this delay. It sends a tool's input to the client as Claude generates it, which reduces the time to the first fragment of a large parameter, such as a document or a block of code. It is meant for latency-sensitive applications. The developer sets `eager_input_streaming` to `true` on the pattern tool and enables streaming on the request.

There is a price. The API neither buffers nor validates the input before sending it, so the assembled text may not be valid JSON. The app should collect the fragments and guard the parse before using the pattern.